**Softr and its Claude connector: an introduction**

Softr's entry in the Claude marketplace describes the product as an AI app builder that turns data into apps, portals and automations. Its tagline is "Build internal tools, workflows and databases all in one platform." The entry offers a connector, an integration through which Claude gets direct access to the user's Softr workspace. According to the listing, that access lets a user move from an idea to a working, published app in a single conversation.

The connector's building abilities fall into three areas.

The first area is databases. Claude can create tables, along with fields that fit the project, and it can structure and import records. It can also browse data sources that the user has already connected.

Applications are the second area. Claude can generate an app on top of the user's data and then add pages and blocks to it and arrange them. It also handles access to the app: Claude can configure sign-up and login, set user groups and page permissions, and manage the app's users.

Workflows, the third area, are multi-step automations. Claude can assemble them from triggers, actions and branching logic, test each step against real data, and publish the workflow when it works.

These three areas line up closely with the tagline, which names databases and workflows directly and lists internal tools alongside them.